A market analyst asks Claude to research eight competitors in parallel from her project, and she notices that only five pieces of work run at once. She wonders whether something is broken.

She is using a project chat in Claude Desktop on third-party (3P), where Claude starts a thread for each piece of work. A thread is a task of the project, and up to five threads of one project work at a time. In Claude Desktop 20.12914.0 or later, a project can go over five, but only until the threads at work across all projects reach a limit set by the device's memory: one thread for each 3 GB, or six on a device with less than 18 GB. On her 16 GB laptop with that version, the project can exceed five until six threads are at work in all projects.